**Q: If the Learning Commons connector is hooked up, can Claude skip the lookups for an ELA or science lesson and just start drafting the tiers?**

No. The `k12-lesson-differentiation` skill, in Anthropic's anthropics/k12-teacher-skills repository, adapts an existing lesson into below, at and above proficiency-level versions. Its reference file on the Learning Commons Knowledge Graph tells Claude to make the ELA and science calls before drafting whenever the connector is available, and it labels skipping them while connected a critical failure. Claude is also told to note any standard code that the lesson being adapted names. For science, that is an NGSS Performance Expectation code. When such a code is present, the step that resolves the standard searches by it.